Seedance 2.0 Reference-to-Video (R2V) produces natural micro-motion on its own, including breathing, gestures and head turns, according to the QuickDesign skill in anthropics/claude-plugins-community. The skill warns that camera-motion verbs such as "slowly zooms in", "pans across" or "static hold" cause defects, because explicit verbs override that natural movement with motion that feels mechanical. It tells Claude not to write them in prompts.